The loud gate in the ip-legal takedown skill, a warning shown before a DMCA takedown is delivered, is filled in from the practice profile, the plugin's configuration file written by its cold-start interview. It names the approver taken from the Enforcement posture → Approval matrix → "DMCA takedown (ordinary)" row. It also lists any automatic escalations in the profile that the matter triggers. The ip-legal plugin belongs to the anthropics/claude-for-legal repository.